An agent on Claude Opus 5 finishes a turn normally, but a tool never executed and the reply contains what looks like a tool invocation in ordinary text. This occasionally happens with thinking disabled, and search or other tool-heavy workloads are the most common setting. No structured `tool_use` block was emitted, so nothing ran. The damage can carry forward, since agentic loops keep that stray text in the history that later turns build on. The artifact is known as tool calls as text.